**Pairing session: two developers plan a Claude tool loop in Python**

*Noor:* Our Claude Messages API agent has web search, which the API runs, and a shell tool, which we run. Should we write the loop ourselves?

*Teo:* The tool runner is the recommendation for most tool use implementations. It takes care of tool execution, result formatting and conversation management. A hand-written loop has a few cases to get right.

*Noor:* What happens when Claude calls both tools in one parallel group?

*Teo:* The API returns `stop_reason: "tool_use"` and leaves the server tool unrun so that our client tool goes first.

*Noor:* Then we need a branch that spots the waiting search.

*Teo:* No branch is required if every `tool_use` response gets the same three steps. We keep the history and append the response's `content` untouched as an `assistant` message. Next comes a user message with only `tool_result` blocks, one for each client `tool_use` block and none for the search. Finally we resend the identical `tools` array so that the search is still defined.

*Noor:* What if the token limit cuts off the shell call?

*Teo:* We repeat the request with more room. Our tools are not strict tools, so this check fits:

```python
if response.stop_reason == "max_tokens" and response.content[-1].type == "tool_use":
    response = client.messages.create(
        model="claude-opus-5-6",
        max_tokens=4096,
        messages=messages,
        tools=tools,
    )
```

*Teo:* With strict tools we would retry after any `max_tokens` stop, since the cut-off call can be absent. Enabling Resumable Messages, which are in beta, would replace these steps with that feature's own.